**The boundary of a customer-managed key**

A customer-managed encryption key (CMEK) on Claude Platform lets an organization keep its retained content under a key it manages. The arrangement has one exception, called preservation, and Access Transparency reports it. Access Transparency is the feature, available to eligible customers, that records Anthropic's access to covered content on the Compliance API Activity Feed.

Preservation means that Anthropic holds specific content for longer than the standard retention window. It happens rarely, for instance when a safety review has confirmed that content is severely harmful and an investigation in progress needs it kept. Because the investigation has to continue independently of the customer's key, Anthropic re-encrypts the preserved content outside that key. The scope is narrow: all other retained content remains under the customer's key.

The customer learns of the change through an activity of type `cmek_preserve`. Two points help in reading it.

First, the activity reports a change of state. Human review ordinarily comes before preservation, but an automated safety pipeline can also initiate it, and the event is written in both cases. A `cmek_preserve` entry establishes that the content's retention state changed, whoever or whatever changed it. It does not establish that a person read the content.

Second, one timestamp shifts its meaning with the event type:

| Field | On `cmek_preserve` | On `anthropic_access` (a human view) |
| --- | --- | --- |
| `accessed_at` | When the content was preserved | When the human access occurred |
| `created_at` | When Anthropic recorded the event | When Anthropic recorded the event |

For an entry with `accessed_at` of `2026-07-02T09:41:50.118764Z` and `created_at` of `2026-07-02T09:41:53.204118Z`, the first value dates the preservation, and the second is the recording about three seconds later.